Recruiters at a staffing agency have used claude.ai long enough that their projects are a mix: older ones that bundle chats, newer ones that run as a single conversation, and many archived after a role was filled. The developer asked to label them by client wonders how much of that pile an API can reach.

The Admin API project tag endpoints, in beta for eligible Claude Enterprise organizations, read and set tags (labels such as `cost_code` set to `CC-4410`) on all three groups. Classic projects, with `claude_proj_` IDs, are covered. So are projects in the new projects experience, with `chan_` IDs, and archived projects.

The job still has to handle `404` errors. They come back for deleted projects, projects protected with trusted devices, other organizations' projects, and projects that claude.ai creates for a feature of its own, among others.